A drone-mapping startup has a Python notebook for experiments and a Rust service for production, and both will ask Claude to describe survey results using the company's AWS credentials. An engineer searches both package registries for a separately named AWS package from Anthropic.

For these two languages, support for Claude Platform on AWS (Anthropic-operated access to Claude through AWS) is an `aws` option on the main `anthropic` package. Python turns it on as an extra:

```bash
pip install -U "anthropic[aws]"
```

```python
from anthropic import AnthropicAWS
client = AnthropicAWS()
```

Rust turns it on as a Cargo feature:

```bash
cargo add anthropic --features aws
```

```rust
let client = anthropic::platforms::aws::Client::from_env()?;
```

Built this way, both clients need `AWS_REGION` and `ANTHROPIC_AWS_WORKSPACE_ID` in the environment, since neither value has a default. Once constructed, each is used like the standard first-party client, with bare model IDs such as `claude-opus-5-6`.